Access to most Claude products can be limited to the IP addresses an organization approves. As of November 5, 2026, Enterprise admins could set up that list and manage it on their own, with no need to go through Anthropic. The feature is the self-serve IP allowlist for Claude Enterprise, one of the access controls Anthropic announced that day, and it was released in beta.